**Test plan: checking which versions your memory code produces (Python SDK)**

A service that manages Claude Managed Agents memories from the host side can be tested against the version history that it leaves. Memory stores (public beta) hold small text files that persist across sessions. Each change to a file records a memory version whose `operation` is `"created"`, `"modified"` or `"deleted"`, and no other value exists.

*Case 1: new path.* `memories.create` at an unoccupied path should yield `"created"`.

*Case 2: rename.* `memories.update` with only a new `path` should yield `"modified"`. A move does not appear as a deletion followed by a creation. It shares its value with `content` edits and with an agent's writes to the mounted store.

*Case 3: removal.* `memories.delete` is a mutation too and should yield `"deleted"`.

```python
mem = client.beta.memory_stores.memories.create(
    store.id, path="/drafts/plan.md", content="Ship on Friday.",
)
client.beta.memory_stores.memories.update(
    mem.id, memory_store_id=store.id, path="/final/plan.md",
)

ops = []
for v in client.beta.memory_stores.memory_versions.list(store.id, memory_id=mem.id):
    print(v.id, v.operation)
    ops.append(v.operation)
assert ops == ["modified", "created"]  # newest first

client.beta.memory_stores.memories.delete(
    mem.id,
    memory_store_id=store.id,
    expected_content_sha256=mem.content_sha256,
)
```

The `memory_id=mem.id` argument confines the listing to this one memory's history, so other files in the test store cannot disturb the assertion. The expected order is reversed because versions are listed newest first.

The last call passes `expected_content_sha256`, which turns the delete into a conditional one. The test changed only the path, so it supplies the hash of the original content. To confirm case 3, list versions again with `operation="deleted"`, which shows that one kind of change.

The SDK sets the `agent-memory-2026-07-22` beta header on these calls automatically.